# Change request: turn on Validate tool calls

**System:** Inference hooks, Claude Enterprise organization (the feature exists only for such organizations)

**Approver and implementer:** an Owner or the Primary owner. No other role in claude.ai holds `organization:manage`, the permission required to configure Inference hooks.

**Current state.** **Check prompts and tool calls** is on, as it is by default. Our AI security server, the HTTPS service that returns allow or deny verdicts, therefore receives the `prompt` event, which fires one time for every governed inference request before inference starts. When a tool result comes back, the server also rules on it before Claude uses it. The tool calls themselves are not yet submitted for a verdict before they run.

**Requested change.** Switch on **Validate tool calls**.

**Expected effect.** Whenever a response from Claude contains tool calls, the `tool_call` event fires before any of them runs, and the server can allow or deny.

**Points for the server team.** A single verdict covers all the tool calls in a response. If Claude issues three calls together, the server answers once for the three; it does not return a separate verdict for each call.

**Dependencies.** `tool_call` needs two settings, **Check prompts and tool calls** and **Validate tool calls**. The first must stay on, and `prompt` depends on it as well.

**Out of scope.**

- The `file` event belongs to file checks, which are in beta, and it requires a different setting, **Check files**. This request leaves that setting as it is.
- Claude's final response to the application is not hooked today, and this change does not alter that.